The team behind a warehouse-safety training app already gets Claude through Amazon Bedrock. One developer would like to poke at the API from a terminal with the Anthropic CLI (`ant`), but her commands keep using the login profile stored on her laptop.

`ant` can target Amazon Bedrock from version 2.15.0 onward. It is selected by naming a region, either in the `ANTHROPIC_BEDROCK_REGION` environment variable or with the `--bedrock-region` flag. On an older release she has to upgrade first.

In the CLI's first-match-wins credential order, Bedrock comes just before the active or default profile on disk, so setting the region takes precedence over her stored login. Everything earlier still beats it: `ANTHROPIC_API_KEY`, `ANTHROPIC_AUTH_TOKEN`, a named profile, Workload Identity Federation variables, and the Google Cloud, Claude Platform on AWS and Microsoft Foundry settings. If Bedrock is not chosen, one of those is the place to look.